Halfway through drafting an account plan with his AI assistant, a key account manager keeps leaving the conversation to look up company details in other applications, and he loses his place every time. Draup's marketplace listing for Draup for Sales addresses that problem directly. According to Draup, the plugin brings its account and market intelligence into the AI assistant, so sellers and account teams can research any company in the flow of work instead of switching between tools. Using it is a matter of asking: he poses a question about an account, or about a whole industry, and the answer is grounded in Draup's proprietary data. The research happens in the same assistant where he is writing the plan.